On a recipe website with a Go backend, an engineer has asked Claude for an incremental reply and now holds a value named `stream`. He is unsure how to pull the pieces out of it and where the cleanup belongs.

The stream that `client.Messages.NewStreaming` returns in the Anthropic Go SDK is read in a loop. `stream.Next()` is the loop condition, and `stream.Current()` gives the event for the present pass. An event is one piece of the streamed Messages API response. The cleanup is `defer stream.Close()`, written directly after the stream is created.

```go
// params is an anthropic.MessageNewParams
stream := client.Messages.NewStreaming(ctx, params)
defer stream.Close()

for stream.Next() {
    event := stream.Current()
    _ = event // handle the event here
}
if err := stream.Err(); err != nil {
    log.Fatal(err)
}
```

Because the close is deferred, it runs when his handler function returns. The code that forwards recipe text to the page goes inside the loop.